**Self-test: true or false on hill-climbing file formats**

These statements concern the files of the eval hill-climbing loop for Claude-powered apps: `_state.json` (loop state and report config), `results.jsonl` (one row per case per repetition) and `summary.json` (one per variant).

**1. The average score of a variant belongs in `summary.json`.**
False. That file is a report header with optional fields such as `description`, `target` and `suspicious`. Aggregates are recomputed from `results.jsonl`.

**2. `"target": "model"` is a listed value in `summary.json`.**
False. The values are `"system_prompt"`, `"skill"`, `"tools"` and `"code"`.

**3. `"grade": true` is a valid score.**
True. A bool works, as does a number or a dict of the form `{metric_id: number}`.

**4. Judge reasoning is nested inside `grade`.**
False. It sits beside `grade` in the optional `explanation` dict, as in `{"quality": "Cites two sources; balanced."}`, for metrics of the judge kind.

**5. The report needs `metrics` in `_state.json`.**
False. When the key is missing, metrics are inferred from the union of grade keys. A declared entry has an `id` and a `kind` (`binary`, `judge`, `float`) and can add `label` or `better`, as in `{"id": "verbosity", "kind": "float", "better": "lower"}`.

**6. A row can carry free-form data.**
True. `meta` is an arbitrary dict that appears in the transcript header. `attachments` is a separate optional list of `{kind: "image"|"file"|"url", ref, alt?}` items shown alongside the prompt.

**7. `cost_usd` is always derived automatically.**
False. The full report viewer derives it only when that viewer is on disk. Otherwise it is computed per row from current model prices, with cache writes at 1.25× the input rate and cache reads at a price that differs by model.